# Which Jira Cloud metadata endpoint answers my question?

This guide matches common lookup questions to the Jira Cloud REST API endpoints listed in the jira-api skill, which belongs to the jira plugin in Anthropic's claude-tag-plugins repository.

**Which fields exist?** Call `GET /rest/api/3/field`. It returns every field, system and custom, with `id`, `key`, `name` and `schema`. Custom fields carry names of the form `customfield_NNNNN`.

**Where is one particular field?** Use `GET /rest/api/3/field/search`, whose params are `query`, `type` (`custom` or `system`) and `orderBy`.

**What can be chosen in a select-list custom field?** This takes two calls, because options are defined per context. A context states which projects and issue types a custom field applies to. `GET /rest/api/3/field/{fieldId}/context` supplies the `contextId`, and `GET /rest/api/3/field/{fieldId}/context/{contextId}/option` then returns the options.

**Which priorities or resolutions are there?** Choose the paged search endpoints, `GET /rest/api/3/priority/search` and `GET /rest/api/3/resolution/search`. Their list-all counterparts are deprecated.

**Which issue types and labels exist?** `GET /rest/api/3/issuetype` lists all issue types. `GET /rest/api/3/label` lists all labels and is paged.

**Which statuses exist, and how do they roll up?** For every status, call `GET /rest/api/3/status`; for one, call `/rest/api/3/status/{idOrName}`. The broader `To Do`, `In Progress` and `Done` groupings come from `GET /rest/api/3/statuscategory`.

**How is the workflow set up?** Workflow definitions are read with `GET /rest/api/3/workflows/search`. To learn which workflow scheme a given project uses, pass its `projectId` to `GET /rest/api/3/workflowscheme/project`.